Hand-rebuilding the Claude API request is the wiring mistake to avoid when writing an eval runner, the script that feeds test inputs to a Claude-powered app. It happens when the runner's author finds the system prompt and model string in the codebase and sends a fresh request built from those two values. That request skips the app's retry logic, tool wiring and context assembly, along with any other code that sits between an input arriving and Claude being called. The claude-api skill's build-eval workflow rules it out because the eval has to exercise all of that code.